`MuteBotAudioListener` is the listener class in the Mute Bot example of the Zoom plugin's Windows Meeting SDK guide (anthropics/knowledge-work-plugins). It inherits `IMeetingAudioCtrlEvent` and overrides `onUserAudioStatusChange`, `onUserActiveAudioChange`, `onHostRequestStartAudio` and `onMuteOnEntryStatusChange`. When the host requests an unmute, it calls `handler->Accept()` provided the handler is non-null. The file opens with four includes and the SDK namespace.

```cpp
#include <windows.h>
#include <cstdint>
#include <meeting_service_components/meeting_audio_interface.h>
#include <iostream>

using namespace ZOOM_SDK_NAMESPACE;
```

```cpp
void onHostRequestStartAudio(IRequestStartAudioHandler* handler) override {
    std::cout << "[AUDIO] Host requested unmute - auto accepting" << std::endl;
    if (handler) {
        handler->Accept();  // Automatically accept host request
    }
}
```